**Q: We sized `max_tokens` tightly around our expected answers on Claude Opus 4.8, with thinking off. How should we size it on Claude Fable 5.2, and how do we keep the reasoning short?**

On Claude Fable 5.2, `max_tokens` covers thinking plus response text, so a limit fitted to the answer alone needs revisiting. Thinking tokens are also billed as output tokens. You can't switch thinking off, since `thinking: {type: "disabled"}` returns a 400 error on Claude Fable 5.2. The control you have is `effort`, which sets how deeply the model thinks: lower it where you want less thinking. Pick the level by running a fresh effort sweep, comparing levels on your own evals, instead of carrying over a setting tuned for Claude Opus 4.8.